**Document work in private markets, as taught in "Claude for Investing Teams"**

"Investing runs on documents." That statement opens Anthropic's description of its on-demand webinar "Claude for Investing Teams," and the examples that follow it are CIMs, data rooms, filings, models, memos and LP letters. A CIM is a confidential information memorandum, and an LP is a limited partner in a fund. The aim of the session is to show investment professionals at private-markets firms how Claude handles this material in practice, in the workflows that deal teams run daily.

Four applications frame the teaching: Excel, PowerPoint, Word and Outlook. The webinar covers how Claude works inside them and how it works across them. It ties both to named use cases such as deal screening, the step from diligence to IC (the investment committee), portfolio monitoring, and reporting together with LP communications.

Alongside the use cases, the session addresses adoption. It contains real demos and best practices for rolling Claude out to investment teams, and these are drawn from real firms such as Apollo. Anthropic describes the rollout practices as proven. Apollo is also represented among the featured speakers by Victoria Yeow, a Private Equity Principal at the firm. She appears with two people from Anthropic: Peter Nolan, Head of Asset & Wealth Management, and Jonathan Kim, Asset & Wealth Management GTM.